On a Mac running macOS 13 or an older version, Claude Desktop could never capture the screenshots needed for computer use. For that reason, the 2026-10-01 release, v2.19675.0, dropped computer use on those systems and stated macOS 14 as the minimum. Someone who cannot use the feature can find out why by opening Settings: since that release, the Computer use section remains on screen and describes why computer use is unavailable.